Claude Code on the web, now called cloud sessions, lets a user assign multiple coding tasks to Claude, and those tasks run on cloud infrastructure that Anthropic manages. When Anthropic introduced the feature on October 20, 2025, it named three kinds of work that it considered a good fit: tackling bug backlogs, making routine fixes, and doing parallel development work.